# Model coverage as subtraction: the Mythos family and background compaction

Four of the model lists for background compaction can be learned together, because they differ only in their Claude Mythos entries. Background compaction is the Messages API beta (header `compact-2026-09-04`) in which a summary request runs alongside an ongoing conversation.

Begin with the 14 models that all four lists share:

- Claude Fable 5.2, Fable 5.1 and Fable 5
- Claude Opus 5.6, Opus 5.5, Opus 5, Opus 4.8, Opus 4.7 and Opus 4.6
- Claude Sonnet 5.6, Sonnet 5.5, Sonnet 5 and Sonnet 4.6
- Claude Haiku 5.5

The **Claude API** adds four Mythos models, namely Mythos 5.2, Mythos 5.1, Mythos 5 and Mythos Preview, for a total of 18. No other platform names Mythos Preview for this feature.

**Claude Models on Google Cloud (Google managed)** and **Microsoft Foundry (hosted on Anthropic)** share one list of 17. It is the Claude API's set with Mythos Preview removed, leaving Mythos 5.2, Mythos 5.1 and Mythos 5.

**Amazon Bedrock (bedrock-runtime)** loses one more. Mythos 5 is missing, so its 16 models include only Mythos 5.2 and Mythos 5.1 from the family. Access there is through the InvokeModel API.

**Claude Platform on AWS** stops at the shared 14 and lists no Mythos model.

The pattern does not extend to the two remaining platforms. Amazon Bedrock without the bedrock-runtime qualifier and Microsoft Foundry hosted on Azure have shorter lists that also omit models outside the Mythos family, such as Claude Opus 5.6.